At a marketing agency, an administrator named Leila has colleagues working with Chat and Cowork unified turned on. She wants to know, for one colleague on one day, how much was chatting and how much was Cowork session work.

The Claude platform's organization Analytics API describes this with `AnalyticsChatCoworkUnifiedMetrics`, which holds activity in Chat and Cowork unified for one user on one day. It has two parts: `chat` holds chat activity and `sessions` holds Cowork session activity. Two related objects describe each kind. `AnalyticsChatCoworkUnifiedChatMetrics` is chat activity recorded while members had Chat and Cowork unified turned on, and `AnalyticsChatCoworkUnifiedSessionsMetrics` is Cowork session activity recorded under that same condition. Leila reads `chat` for the conversations and `sessions` for the Cowork side, keeping in mind that both concern activity in the unified mode.